**Does the clock stop on workflow runs while an agent is paused? Self-hosted Claude Managed Agents.**

No. Time spent paused counts toward a workflow run's time limit. Unpausing the agent doesn't restart the runs either: a run that paused with the agent stays paused. To continue one, send its session a message that asks the agent to resume it.

That running clock has a side effect. If a run ends after you unpause, for example by reaching its time limit, the agent can begin a turn although nobody sent it a message. To rule this out, end each session's runs before you unpause, and wait until they no longer appear in the list of open runs.